The use-case-triage skill of Anthropic's ai-governance-legal plugin (claude-for-legal repository) tells Claude to read the team's practice profile before triaging anything:

```
~/.claude/plugins/config/claude-for-legal/ai-governance-legal/CLAUDE.md
```

Claude is to confirm that the use case registry in that file is populated, and if it is not, to stop and direct the user to setup. The skill treats the registry and the red lines recorded there as authoritative, on the ground that "Generic AI ethics reasoning is not a substitute for what this company has actually decided."